**Q: I'm defining a type for the object that comes back after creating a Claude API federation rule. What top-level fields should it have?**

The 200 response of `POST /v1/organizations/federation_rules` has 20 top-level fields, which group as follows:

- Identity: `id`, `type`, `name`, `description`
- Issuer: `issuer_id`, `issuer_name`
- Matching and token settings: `match`, `oauth_scope`, `target`, `token_lifetime_seconds`, `attributes`
- Workspaces: `applies_to_all_workspaces`, `workspace_id`, `workspace_ids`
- History: `created_at`, `created_by_actor_id`, `updated_at`, `updated_by_actor_id`, `archived_at`, `archived_by_actor_id`

A few need care. `attributes` is not yet supported and is always null. `workspace_id` is the legacy single-workspace binding, so prefer `workspace_ids`, which is itself ignored at exchange time when `applies_to_all_workspaces` is true. If `archived_at` is set, the rule is archived and rejects token exchange.